On Amazon Bedrock, through either `bedrock-runtime` or `bedrock-mantle`, the AWS account decides who may continue a stopped Claude turn with a given token. It fills the role that the receiving organization and workspace play in the general rule, under which no other organization or workspace can use the token. This is the scope of a resumption token in the beta feature Resumable Messages. A token of the `available_on_other_model` kind is additionally tied to its platform.